A recruiting firm's engineer has closed a breached connection between Claude and two internal services, a candidate database and the login service that authorizes access to it. Her checklist covers the connection's own tokens, and she assumes the services behind it can stay as they are.

With a compromised MCP tunnel in Claude Enterprise, they can't be left alone. An intruder who holds the connect token and a certificate's private key from the tunnel stack can run a proxy that Anthropic trusts and read the organization's requests. The response therefore includes rotating the OAuth tokens and secrets issued by each server that the tunnel routes to, and any authorization server is on that list. For this firm, that means both the candidate database's MCP server and the login service. This rotation is separate from the Owner's revoking of the tunnel's setup tokens and connect tokens.